Thread archiving in Claude Managed Agents (beta) multiagent sessions has one precondition: the thread is idle. The `requires_action` state qualifies, so a thread parked on a pending tool call goes straight to archive with no interrupt beforehand. A `user.interrupt` is needed first only when the thread is running. Threads that belong to a dynamic workflow run are the exception, and none of them can be archived while the run remains open.